**The `'timeout'` request option in the Claude API PHP SDK**

`'timeout'` exists as an option in `requestOptions:`, yet the Claude API PHP SDK does not enforce it. Set alone, it has no effect. The limit that works is configured in seconds on the HTTP client, here `GuzzleHttp\Client`, which is handed to the SDK under the `'transporter'` key. This example allows five seconds and keeps the default retry count.

```php
use Anthropic\Client;
use GuzzleHttp\Client as GuzzleClient;

$client = new Client(requestOptions: [
    'transporter' => new GuzzleClient(['timeout' => 5.0]),  // seconds
    'maxRetries' => 2,  // the default
]);
```